A meeting notes product has served one consulting firm for a long time through a Claude Platform workspace dedicated to that firm. The firm now wants to hold its own bucket, and the developer plans to upgrade the existing workspace in place. He then notices that it's on Legacy zero data retention (Legacy ZDR).

The setup the firm wants is a customer-held bucket with Enterprise Frontier Safeguards (EFS). The dedicated workspace is a linked workspace, one tied to a single customer's user profile. EFS can't be turned on for a linked workspace that is on Legacy ZDR, so the in-place plan doesn't work.

Instead, the developer creates a new linked workspace for the firm and moves the firm's traffic to it. Turning on EFS in an existing linked workspace through the Admin API applies only to workspaces that aren't on Legacy ZDR.